`image.pullPolicy` must be `IfNotPresent` in every sandbox values file if you preload images on your Kubernetes nodes and upgrade self-hosted Claude Managed Agents from 0.16.0 or earlier. A sandbox values file is a file such as `cma-values.yaml`. Without this setting, sandboxes don't start.